The risk assessment skill (Skill 2) in Anthropic's bio-research plugin closes with the claim that "Spending time on risk analysis is the most valuable investment a scientist can make." Its reasoning is that a well-understood risk profile enables either moving forward with confidence or pivoting with clarity, and it counts both as valuable outcomes. The skill also says that a rigorous risk assessment helps avoid years of work on projects with insurmountable obstacles.